**Tracing a chart digest that ends in `9d92aa17`**

Consider a deployment note for a Claude Enterprise MCP tunnel that records only this value:

```text
sha256:0a37c8cdadc366611c92db24d0c13bb616484d036acf7454b1d275fe9d92aa17
```

It was published on December 15, 2026, with the release that introduced Helm chart 3 as a published chart. No published chart 3 release came before that one. The value is the digest of the Helm chart `tunnel` at version `3.0.0`, and the release was 3.0.0.